**Comparing the Data Table Tools in Zoom Canvas for Claude**

Managing data tables is one of the abilities that the Zoom Canvas listing on the Claude marketplace attributes to Claude once Zoom Canvas is connected. The listing names it alongside organizing files and pages, adding collaborators, adjusting sharing permissions and transferring ownership. The data table tools all begin with the prefix `canvas_data_table_`, and their names sort them into three levels: the table itself, its columns and its rows.

| Action in the name | Table level | Column level | Row level |
|---|---|---|---|
| Create | `canvas_data_table_create_data_table` | `canvas_data_table_create_column` | `canvas_data_table_create_rows` |
| List or query | `canvas_data_table_list_data_tables` | `canvas_data_table_list_columns` | `canvas_data_table_query_rows` |
| Update | `canvas_data_table_update_metadata` | `canvas_data_table_update_column` | `canvas_data_table_update_rows` |
| Delete | None listed | `canvas_data_table_delete_column` | `canvas_data_table_delete_rows` |

Three tools sit at the table level, while columns and rows have four each. The names differ in small ways that matter when a reader tries to recall them exactly. Tables and columns use the verb "list," but the row tool uses "query." The create, update and delete tools for columns take the singular "column," whereas every row tool takes the plural "rows." At the table level, the update tool is named for metadata.